**Before I roll out `/brief daily` from the legal plugin to my team, I'd like to know how the output is laid out. What headings will they see?**

The `/brief` skill in Anthropic's legal plugin (anthropics/knowledge-work-plugins) uses a template titled `Daily Legal Brief -- [Date]` with seven sections, in this order:

1. Urgent / Action Required, sorted by urgency
2. Contract Pipeline, split into Awaiting Your Review, Pending Counterparty Response and Approaching Deadlines
3. New Requests, meaning those received since the last brief
4. Calendar Today
5. Team Activity
6. This Week's Deadlines
7. Sources Not Available

The last section lists any sources that were not connected or that returned errors, so readers can see what went unchecked.